**Recovering a Claude Code conversation with corrupted tool history**

Suppose a Claude Code session fails with `API Error: 400 due to tool use concurrency issues`, meaning its `tool_use`, `tool_result` and `thinking` blocks don't match what the API expects. Check the model first. On Opus 4.7 or Opus 4.8, update before anything else, since releases before v2.1.156 can hit this error in ordinary tool use and rewinding won't remove it; the command is `claude update`. Then return to a checkpoint that predates the corrupted turn and carry on from that point, either by pressing Esc twice or by running `/rewind`.